**Q: A colleague told me the Braze connector for Claude is strictly read-only, so Claude can't create anything in Braze. True?**

That is not quite accurate. The Braze connector for Claude does have write support, but its Claude marketplace listing describes that support as limited. It covers three things: content blocks, email templates, and media library asset uploads. Each has a matching tool in the listing:

- `create_content_block` for content blocks
- `create_email_template` for email templates
- `create_media_library_asset` for media library uploads

Those three are the listed write tools. The other tools that the listing names, such as `get_campaign_list` and `get_canvas_details`, begin with `get_`. Campaigns, canvases, and catalogs are not among the areas that the stated write support covers.